**Q: My assumption is that when a security hook in Anthropic's Long-Horizon Coding Agent Demo blocks something, the agent never finds out and is just stuck. Correct?**

No, the agent is told about the denial. In the archived riv2025-long-horizon-coding-agent-demo repository, security hook denials go through `_deny_response()` in `src/security.py`, which the onboarding guide calls the standardized hook denial format. The function returns a structured dict, and the Claude SDK presents that dict back to the agent as an error message. Having seen the error, the agent can try a different approach. For instance, if the agent tries to mark a test as passing in `tests.json` without reading the screenshot first, the hook returns a deny response with an explanation.